**Q: I assumed that once I approve a plan, Claude Code finishes everything alone and the planning stage no longer matters. Is that right?**

Not quite, on either point. Claude Code does its best to troubleshoot before it treats an approved plan as finished, but there will be times when you have to step in. The planning stage also stays useful. If you used Plan Mode, where Claude explores and proposes a plan before editing any files, then after execution you have the context of how the results were reached. That context helps guide Claude's next decisions when you intervene.